**I just installed the ai-governance-legal plugin and tried the AI inventory, but Claude pointed me to some interview instead. Why would it do that?**

Claude is following the first step of the ai-inventory skill from Anthropic's claude-for-legal repository, which is to read the plugin's config file before doing anything with the inventory:

```
~/.claude/plugins/config/claude-for-legal/ai-governance-legal/CLAUDE.md
```

If that file doesn't exist, or if it still contains `[PLACEHOLDER]` markers, the skill tells Claude to direct you to `/ai-governance-legal:cold-start-interview` first. That interview is the plugin's first-run step, in which it learns things such as whether you are a builder, a deployer or both, and which regulations apply to you.